# Field guide: four things to find on a device running Claude Desktop on 3P

This guide is for a technician working on a device where the user runs Claude Desktop on third-party (3P) and may also use standard Claude Desktop, the mode with a claude.ai sign-in.

**A session's content.** Look in the session's working directory under `local-agent-mode-sessions/` in the 3P application-data directory. For a session in the Claude tab that ran on the device, `audit.jsonl` holds the full prompts, responses, and tool inputs and results, including the text of files that Claude read or wrote. Thinking text, permission decisions, the model, and token usage are there too. A Code session has no `audit.jsonl`.

**Memory notes.** These Markdown files are under `local-agent-mode-sessions/.../memory/memory/`. The app keeps no synced copy on a server.

**Live artifacts, scheduled tasks, and project files.** The default location is `~/Claude/`, and both modes write to it while listing only their own items. If the user clicked **Change** beside **Storage folder** in **Settings > Desktop app**, expect two folders. The app copied the entire contents, the other mode's files among them, to the new location and left the old folder where it was.

**App logs.** Ask for a diagnostic report, or for the `.zip` file from **Help > Troubleshooting > Show Logs in Finder**, which Windows labels **Show Logs in File Explorer**. Either one includes log lines from 3P mode and from standard mode, so the mode in which the user creates it makes no difference to that.